MGT Quoting is a plugin listed in the Claude marketplace for insurance agents. It lets a licensed agent quote MGT small-business commercial insurance without leaving Claude, with support for checking appetite, classifying the business, and creating, editing and validating quotes. Its marketplace listing states two limits: the plugin is for licensed insurance professionals only, and its quoting output is not insurance advice.